Reviewing an intern's four-box company slide, an associate sees three bullets in one box and wonders how much each should really hold. The fsi-strip-profile skill, which belongs to the investment-banking plugin in Anthropic's anthropics/financial-services repository, sets content targets for each quadrant of a strip profile, its term for a dense company profile. Company Overview needs 6-8 bullets minimum, such as HQ, founding, employees and CEO/CFO. Business & Positioning takes 6-8 bullets, for example revenue drivers, products and market share %. Key Financials is either a table with 8-10 rows or a chart plus 4-5 key metrics. The fourth quadrant holds 5-7 bullets on ownership %, recent M&A, developments and catalysts. Measured against these targets, the intern's three-bullet box needs more content.